A nurse's aide on night shifts wants to go through her own prescriptions and past visits by asking questions in ordinary language. Two practical doubts hold her back. Could a clumsily worded question end up changing something in her chart? And once she has finished looking things over, can she switch the connection off?

Flexpa's listing in the Claude marketplace answers both in one sentence: "Flexpa never writes to your record, and you can revoke access at any time." Flexpa is a health data interoperability company, and its connector for Claude retrieves a person's record after that person authorizes access. By the listing's account, the connector never writes to the record, so her questions do not alter her chart. The authorization she grants is also not permanent, since she can revoke it whenever she chooses, with no set time at which she must do so.